**Q: Does an expired one-turn system note invalidate the thinking blocks Claude produced after it?**

Not if you leave the note alone. This concerns turn-scoped system messages in the Claude Messages API: `role: "system"` messages with `clear_at: "next_user_message"`, in beta with the `mid-conversation-system-clear-at-2026-08-21` header. When a later user message arrives, the note is cleared, so the model stops receiving its text while the message remains in the array.

On models with preserved thinking, keeping it there means the conversation ahead of each later thinking block is unchanged, and those blocks stay valid. Trouble comes from edits. Dropping the note, changing when it clears, or rebuilding it with a fresh timestamp makes every later thinking block fail the prefix check on those models, and the request can return a 400 error.